Claude Models on Google Cloud (Anthropic managed) comes with two support channels. Anthropic Support (https://support.claude.com/en/articles/9015913-how-to-get-support) looks after Claude itself, a scope that includes models, API errors, and rate limits. Google Cloud Support (https://cloud.google.com/support) looks after your Google Cloud account, access, and billing. The offering is the Claude API, run by Anthropic and reached through your Google Cloud project, so each company supports the part that it handles.